Delete Skill on Microsoft Foundry removes a Skill through the Foundry resource's own hostname and authenticates with the `api-key` header:

```bash
curl https://$ANTHROPIC_FOUNDRY_RESOURCE.services.ai.azure.com/anthropic/v1/skills/$SKILL_ID \
    -X DELETE \
    -H 'anthropic-version: 2026-10-21' \
    -H "api-key: $ANTHROPIC_FOUNDRY_API_KEY"
```

The value of `$ANTHROPIC_FOUNDRY_RESOURCE` forms the first part of the host, before `.services.ai.azure.com`. The path begins with `/anthropic`, followed by `/v1/skills/` and the ID of the Skill to delete.